The earlier HIPAA configuration for Claude Code (local mode) and Cowork (local mode) is what some Claude Enterprise organizations have instead of the unified HIPAA configuration. "(local mode)" means a session that runs locally rather than in the cloud. The steps for preparing members' computers to run Cowork (local mode) apply under either configuration. Enabling HIPAA for chat only is different: an organization in that state has neither the earlier configuration nor the unified one.